**Configuration review: managed keys for a Claude Desktop 3P rollout**

A colleague proposed the values below for a third-party (3P) deployment. All of them rely on Claude Desktop v1.37937.0 (2026-08-25), which added or changed these keys.

```
mcpToolTimeoutSec: 180
skipWebFetchPreflight: true
organizationInstructions: "Never run curl."
```

The proposal also asked for an argument-scoped `WebFetch` entry in `builtinToolPolicy`.

**`mcpToolTimeoutSec`.** This key sets how long a Model Context Protocol (MCP) tool call may run before it times out. The default is already 180 seconds, so the line repeats the default. Change the number only if tools need a different limit.

**`skipWebFetchPreflight`.** Approved if the network blocks api.anthropic.com. The key is off by default. Once it is enabled, Code sessions stop contacting that host before they fetch a web page, and this fixes fetches that fail on such networks.

**`organizationInstructions`.** The sentence fits the 3,000-character limit, and it would be appended to Claude's system prompt in Chat, Cowork and Code sessions. It would not block anything, though, because the key supplies guidance and not an enforced control. A rule about that command belongs in `builtinToolPolicy`, which v1.37937.0 changed to accept Claude Code permission rules scoped by argument:

```
Bash(curl *)
```

**The `WebFetch` entry.** Please remove the argument. `WebFetch` and `WebSearch` must be written as bare tool names, and the app rejects entries that are not usable rules with a configuration error.